**`computer_20250124`**

`computer_20250124` is the version of Claude's computer tool for which the computer use lesson in the Claude Academy course "Claude with Amazon Bedrock" is written. Computer use lets Claude request actions on a computer interface. For this version, the developer sends a minimal tool schema that includes the display size. It automatically expands into a long schema with four properties: `action`, `coordinate`, `duration` and `text`.